# What surrounds the agent loop in production: Claude Managed Agents

Getting a Claude Managed Agents agent to do useful work against a test fixture exercises only the agent loop. Serving real users takes more machinery around that loop. The Claude Cookbook production tutorial for Managed Agents, published on April 8, 2026, named five pieces that an app needs first.

**MCP toolsets.** These let the agent talk to a SaaS API through a Model Context Protocol server without sending every call through your application.

**Vaults.** A vault holds one end user's credentials, so that each person's tokens stay apart from everyone else's.

**Webhooks.** Human-in-the-loop work, in which a person reviews or answers something before the agent continues, can take a long time. Streaming events during that wait keeps an HTTP connection open throughout. A webhook removes the need for that long-lived connection. You register it in the Console to fire on `session.status_idled`, the signal that the agent is either done or waiting on a tool result. Managed Agents also has a `session.budget_reached` webhook.

**Resource lifecycle verbs.** A workspace accumulates resources the longer an app runs. Five verbs manage them: list, retrieve, update, archive and delete.

**Inference geography pinning.** The `inference_geo` setting pins where model requests run. It exists for residency, and it applies when compliance requires those requests to run in a specific region.

The five pieces answer five separate questions: how the agent reaches outside services, whose credentials it uses there, how your server learns that a person is needed, how you clean up afterwards, and where inference happens.